Autocomplete shows nothing useful when an engineer on a hotel chain's concierge app types `client.messages.` and hunts for the helper that runs tools in a loop. The company's services span several languages, so colleagues will soon hit the same wall.

The helper is the tool runner, the Claude SDK abstraction that replaces a hand-written tool-use loop. It lives under the beta messages namespace, and each SDK spells it in its own style:

| SDK | Method |
|---|---|
| C# | `client.Beta.Messages.ToolRunner()` |
| Go | `client.Beta.Messages.NewToolRunner()` |
| Java | `client.beta().messages().toolRunner()` |
| PHP | `$client->beta->messages->toolRunner()` |
| Python | `client.beta.messages.tool_runner()` |
| TypeScript | `client.beta.messages.toolRunner()` |

Go is the only one with a `New` prefix. Java reaches the namespace through method calls, `beta()` and `messages()`. Python uses an underscore where TypeScript and PHP use camel case. In each language, the list of tools is passed to this method.